On a warehouse scheduling board, shifts are cards that get picked up and dropped into columns. Amara, who automates the board for an operations team, has a session in which the mouse button has been pressed on a card and is still held. She needs to know which step lets go.

That step is `left_mouse_up`, an action in the browser toolset of the Claude beta Messages API. Its input type is `BetaBrowserLeftMouseUpInput`, and it releases the left mouse button at a viewport coordinate, which is a point in the browser's visible area measured in viewport pixels. It completes what `left_mouse_down` begins: that action presses and holds the button, and pairing the two performs a custom drag. In Amara's logs, the release appears as a tool use block with `name: "left_mouse_up"` and `toolset_name: "browser"`.